**Q: Do I need a dedicated retry block for paused turns if my main `while` loop treats `pause_turn` as "append and go again"?**

No. A manual agentic loop for the Claude API that responds to `stop_reason: "pause_turn"` by appending the response to `messages` and repeating the request is already resuming correctly, so a separate block after each request adds nothing. What the loop still needs is a limit on resumes. `pause_turn` comes back when the server-side loop for tools such as code execution or web search reaches its iteration limit, and a resumed request can pause again. Count the resumes and give up after a fixed number, for example five, which prevents an infinite loop.